**I run SEO for a few sites and I'm wary of tools that edit things on their own. My understanding is that Markifact's Google Search Console plugin for Claude asks before it changes anything. Is that right, and what can it actually do?**

That matches what Markifact's listing in the Claude marketplace says: "Every change waits for your approval." As for capabilities, the listing for Google Search Console by Markifact names three. Markifact's Google Search Console MCP pulls queries, pages, clicks and positions, and that data includes AI Overviews and AI Mode results. It also inspects URLs for indexing issues. Finally, it manages sitemaps. These are the listing's own claims about the product.